**Q: Claude Tag won't answer in my Slack channel because of guests. Options?**

Three fixes work when Claude Tag (`@Claude` in Slack) is blocked because your organization restricts it in channels with guest accounts, which is the default:

1. Remove the guests. In Slack, open **Channel details** → **Members** and filter by "guests". Guests show a **guest** badge on their Slack profile.
2. Move the conversation to a channel with no guests.
3. Ask a claude.ai organization owner to change the guest setting for this channel. If you don't know who the owners are, ask whoever set Claude up in your workspace.

To test the fix, mention `@Claude` in the channel. A reply means it worked. The first two fixes also restore workspace search, while the owner's setting restores replies only.